The `prompt` input of Claude Code Action accepts any GitHub context variable in standard GitHub Actions syntax. Its documentation lists these examples:

- `${{ github.repository }}`: repository name
- `${{ github.event.pull_request.number }}`: PR number
- `${{ github.event.issue.number }}`: issue number
- `${{ github.event.pull_request.title }}`: PR title
- `${{ github.event.pull_request.body }}`: PR description
- `${{ github.event.comment.body }}`: comment text
- `${{ github.actor }}`: user who triggered the workflow
- `${{ github.base_ref }}`: base branch for PRs
- `${{ github.head_ref }}`: head branch for PRs

Titles, descriptions, comments and branch names can come from people without write access, so the documentation prefers passing only numbers.